Resource allocation, session persistence and multi-tenant scaling for a self-hosted Claude agent all follow from one architectural fact: every agent that is running is a long-lived process, and it depends on state held locally. The process in question is a `claude` CLI subprocess with its own shell, its own working directory and session files on disk. The component that starts this subprocess and keeps watch over it is the Claude Agent SDK.